**Q: My understanding is that an AI agent doesn't need to scrape the dashboard in the Verifiable React app because there's a JavaScript API for it. Correct?**

Correct. Verifiable React, the todo app in anthropics/cwc-workshops, exposes `window.__verify`, a structured, versioned API meant for machine consumers:

```js
__verify.manifest()       // every unit × fixture × verifier
__verify.current()        // structured result for what's mounted
await __verify.runAll()   // run the full matrix, return results
```

`manifest()` lists every unit (registered component or feature), fixture (named render configuration) and verifier. `current()` gives the structured result for whatever is mounted, and `runAll()` is awaited, runs the full matrix and returns the results. The dashboard at `/verify` is a human rendering of that same data, so in the README's words, "Agent and human see the same truth."